The `name:` argument of `ClaudeLanguageModel` selects the Claude model in Claude for Foundation Models, the beta Swift package that plugs Claude into Apple's Foundation Models framework. It takes a `ClaudeModel` value, and the package has compiled-in constants for this purpose:

```swift
ClaudeLanguageModel(name: .opus5_5, auth: auth)
```

Here `auth` stands for a credential value created earlier in the app. Constant names track the API model IDs, so `.opus5` refers to `claude-opus-5`. Each constant also carries the capabilities of the model it names.